"Resume saved chat" is the one button that fails in a tax preparation tutor. New chats work, but reopening certain old ones returns a 400 `invalid_request_error` of this form:

```text
messages.{i}.content.{j}: Input tag 'fallback' found using 'type' does not match any of the expected tags: {tags}
```

Those chats were created with server-side fallback, the beta Claude API feature that retries a refused request on another model. Their stored history contains a `fallback` content block from a turn where another model took over. The resume code replays that history without a `server-side-fallback` beta, and without the beta the API doesn't accept the block type. Sending `server-side-fallback-2026-07-01` on the resumed request fixes the error, and the beta should stay on every later request of the conversation.